**Planning note: three follow-ups after a diagnostic conversation in Claude**

Consider where a Claude Academy example on Bayesian reasoning leaves its user. Claude Opus 5.5 has found the user's misconception and delivered an interactive base rate explorer (a simulator with adjustable base rates, test accuracy and specificity), a one-page concept map, and `signal-audit-workbook.xlsx`. That file, built from the user's hiring data, has a tab of base rates per pipeline stage, a signal audit tab showing which interview criteria predict success, and a decision framework tab. Each follow-up below builds on something the first conversation produced.

**From the signal audit: challenge a favorite signal.** The workbook supplies a baseline, so the next move is to push on the criterion the team most hopes is real. Because Opus 5.5 scans across large files and datasets before answering, messy numbers get handled without oversimplification. Sample request: "Is the case study a real signal or are we seeing what we want to see?"

**From the workbook: continue in Excel.** Claude in Excel sits in a sidebar within Excel. It can read the data, change formulas and add to the workbook, so the user never leaves the spreadsheet. One fitting task is adding a tab that checks for redundant signals, so that criteria adding no new information can be cut.

**From the concept map: build a sequence.** The user can ask Claude to cover signal detection theory, information gain and the prosecutor's fallacy one at a time, with a workbook exercise for each. Opus 5.5 keeps following instructions across longer conversations without drifting, which preserves the diagnostic context from topic to topic.